**A colleague told me Adspirer Search Ads handles Performance Max on both Google and Bing. Is that right?**

Not as listed. The Claude marketplace listing for Adspirer Search Ads names Performance Max only for Google Ads. On Google Ads, the plugin covers three campaign types: Search, Shopping and Performance Max. On Microsoft Advertising (Bing Ads), the listing names two: search and shopping. So search and shopping campaigns are covered on both platforms, while Performance Max appears on the Google Ads side alone. Your colleague is right that Adspirer works with both platforms, but the campaign types listed for each are different.